Agents at a ticketing company complain that half-typed replies vanish or show up in the wrong conversation when they move between customers. The developer who owns the Zoom Contact Center integration finds that her code keeps one shared state object for everything.

The Contact Center Web preflight runbook in the partner-built Zoom plugin, in Anthropic's knowledge-work-plugins repository, advises against that design. It says to track state by `engagementId`, the identifier of an engagement, and warns: "do not assume single engagement forever."

It adds two related rules. Service and channel state should stay isolated per active engagement, and context-switch events should be handled without losing draft or chat workflow state. She restructures the code so that each `engagementId` has its own draft and channel state, which remain in place when the context switches to another engagement.